**Container crashes at startup with `ValueError` on the line `AsyncAnthropicBedrock()`. No request has even been sent. Only change: `anthropic` Python SDK went from 0.x to 1.x. Why?**

The likely cause is a missing AWS region. In 0.x, `AnthropicBedrock()` and `AsyncAnthropicBedrock()` handled that by issuing a warning and falling back to `us-east-1`. In 1.x both Bedrock clients raise `ValueError` at construction when no region is configured, which explains a failure before any request.

Give the client a region, either through `AWS_REGION` in the container's environment or as an argument:

```python
client = AsyncAnthropicBedrock(aws_region="<your-region>")
```

Use the region your deployment is meant to run against. Write `"us-east-1"` only after confirming that the old implicit default is what you were actually using.